The deadline for supporting a new entry format in your own verification code is the moment your organization's Access Transparency log starts writing it. Two things must be in place by then: the field set of that leaf version, and the logic choosing which versions' entries to rebuild for a served event. Version `0x02`, for example, adds the optional `user_profile_id` to the 11 required fields of `0x01`. This duty falls on anyone who maintains a custom verifier for the beta transparency log in place of running `axt-verify`.